**I use Cowork projects every day and also work in Claude Code. Can I use the same projects there?**

That depends on which version of projects you have. Classic projects in Claude Cowork, the workspaces that group related tasks with their own files, context, instructions, and memory, aren't available in Claude Code.

The new version of projects, which is in beta, does work in Claude Code, but only where it's turned on. It has a limit of its own to weigh: projects on the new version can't be shared, while classic Cowork projects can be shared on Team and Enterprise plans.